**Q: Cutting off Claude's access in Claude Tag: how?**

Revoke the identity. Claude Tag uses an access model called agent identity, in which Claude works under distinct identities that admins set up rather than under individual employees' accounts. Revoking one of those identities ends Claude's access everywhere that identity was used. Anthropic says this takes much less effort to manage than the alternative of auditing individual agent actions across dozens of user accounts.